**I can call models fine on Claude Models on Google Cloud (Anthropic managed), but I can't get into the Claude Console. And can I script org administration with the Admin API instead?**

Your identity probably holds `roles/claude.user`, which covers making calls. Among the predefined roles, `roles/claude.admin` is the only one that can open the Claude Console, and on this platform you reach the Console from the Google Cloud console. If you only need a value such as the workspace ID, ask someone who has Console access. Don't count on the Admin API as a full replacement, because most of it is not offered on this platform. For tasks that can be done either in the Console or through the API or the `ant` CLI, prefer the API or `ant`.